Halfway through each month, the finance lead at a craft brewery group wants to know which employees are nearing their Claude allowance, and today she asks people one at a time. The Spend Limits API, available to Claude Enterprise organizations but not to Claude Console organizations, covers everyone in a single listing. `GET /v1/organizations/spend_limits/effective` returns one row for each current member. A row holds the effective spend limit (the limit that actually applies), its `source` (the level it was resolved from, such as seat tier or per-user override) and `period_to_date_spend`. The call needs an Enterprise Admin API key with the `read:spend_limits` scope. With the Python SDK:

```python
client = anthropic.Anthropic()

effective_limits = client.beta.organization.spend_limits.effective.list(limit=20)

for effective_limit in effective_limits:
    scope = effective_limit.scope
    if scope.type == "user":
        amount = effective_limit.amount or "unlimited"
        print(f"{scope.user_id}: {effective_limit.period_to_date_spend} of {amount}")
```

The client reads the key from the `ANTHROPIC_API_KEY` environment variable.